The `thinking` block in a Claude Messages API response has to be sent back during tool use. It belongs in the follow-up request's `assistant` message, next to the `tool_use` block that holds the tool call. Empty `thinking` text does not lift the requirement, so the block below is returned as received.

```json
{
  "role": "assistant",
  "content": [
    { "type": "thinking", "thinking": "", "signature": "EosnCkYICxIMMb3L" },
    {
      "type": "tool_use",
      "id": "toolu_01T1x1fJ34qAmk2tNTrN7Up6",
      "name": "get_weather",
      "input": { "city": "San Francisco" }
    }
  ]
}
```